# Runtime, nodes and network: what a cluster supplies to a sandbox

A sandbox in self-hosted Claude Managed Agents is a pod where a worker runs the agent's shell and file tools. Outside Google Kubernetes Engine, the operator declares the cluster type with `platform` in `cma-values.yaml` (`eks`, `aks` or `generic`) and supplies several pieces. Two are common to all three types: the upstream Agent Sandbox controller with its extensions, and a network plugin that enforces NetworkPolicy.

**The runtime** differs by platform. An Amazon EKS node group registers gVisor's `runsc` as a containerd handler named `runsc`, and the chart then registers the `gvisor` RuntimeClass against that handler. Azure Kubernetes Service (AKS) uses a node pool with Pod Sandboxing, and the chart should be tested on the cluster before agents take on real work. A `generic` cluster brings its own RuntimeClass for gVisor or another sandboxed runtime and names it in `runtimeClass.name`. Where nodes support neither gVisor nor Kata, sandboxes can run under `runc`, at the cost of weaker isolation, because they then share the node's kernel.

**The nodes** on EKS and AKS are marked identically, with the label `cma.anthropic.com/sandbox-node=true` and the taint `cma.anthropic.com/sandbox-node=true:NoSchedule`.

**The network** needs one more value on AKS, the name of the policy engine: `cilium`, `calico` or `azure`. A Calico cluster would include these values:

```yaml
platform: aks
aks:
  networkPolicy: calico
egress:
  mode: publicInternet
```

The egress mode stays `publicInternet` there because `closed` and `gateway` depend on `cilium`. Those two modes also need LocalDNS, the node-level DNS proxy on AKS, turned off, plus extra setup from the documentation in the release archive.